**Full rerun or partial rerun?**

Repeating too much can undo your own repairs in a Docker Compose upgrade of self-hosted Claude Managed Agents: a second extraction of the archive wipes fixes in the new `docker-compose.yml`, and every preparation run replaces the new `.env` and `compose.config.yaml`. Keep your edits to those last two somewhere safe and stay in the same terminal. The partial rerun, two commands issued from the old Compose directory after following the error's instructions, is for failures of `keep-names.sh` or `cp`. The full rerun of every command, once the cause is corrected, is for a failed `tar`.